**Listing the ways a veteran account stops paying**

For an on-call runbook, the operations lead at a hotel guest-messaging product is writing down what could suddenly stop Claude usage being charged to the hotels that joined earliest.

These hotels pay through their own Claude organization using Linked billing, in beta on Claude Platform, and they approved only the deprecated scope `org:billing_attribution`. They hold no token of their own, so the product bills them as its operator service account, the identity of its back end. Two events tied to this scope belong in the runbook. Billing a hotel stops when its connection to the app ends. It also stops when the app turns off operator-only authentication, because from then on only customers' own access tokens can bill. Hotels that approve again with `billing:attribution offline_access` get their own tokens, so that step should come before the setting is turned off.